The `thinking` block returned with thinking titles is an ordinary `thinking` block in the Claude Messages API. Titles are beta status lines, streamed when `thinking.display` is `"titles"`, that take the place of the block's summary. The block goes back to the API unchanged, under the same rules that govern sending any thinking block back. Cost is based on the full thinking tokens, not on the short titles that the client sees.